An on-call engineer at a logistics firm finds that an agent's session died in the middle of a job. The agent had just written down something about a carrier's file format, and he asks whether anything tries to save such notes when a run is cut short.

In the docker-memory demo of the anthropics/claude-quickstarts repository, something does. Each session's container holds a local copy of a memory store, a set of memory files kept on the server, and the Python SDK syncs that copy. A session that ends cleanly gets one final reconcile, the per-file pass in which local-only changes upload and remote-only changes download. A session that dies mid-run gets a bounded push-only flush in its place. Push-only means that changes travel in one direction, from the directory up to the server, and bounded means that the attempt has a limit. He can then list the store's memories to see whether the note arrived.